**cosign's role in a Claude Enterprise MCP tunnel deployment**

cosign, at version 3 or later, is the tool an engineer runs to check the signatures on an MCP tunnel release for Claude Enterprise. Anthropic's release workflow signs the Helm chart and two images: `tunnel-gateway`, which is the proxy, and `tunnel-client`. The check is the engineer's job because Helm, Argo CD, and Docker never examine those signatures. It belongs before the first install and again before each upgrade.